The operations lead at an asset manager is compiling an inventory of what each proposed Claude add-on contains. Portfolio managers have asked her whether one of them goes beyond single deals and loans, toward filtered searching and whole portfolios.

For the Morningstar Credit Analytics connector for Claude, the marketplace listing on claude.com names two relevant groups. The explorer tools are explorer_filters_get, explorer_filter_options_get and explorer_search. The portfolio tools are Portfolios, PortfolioIntelligenceData, PortfolioIntelligenceUi and Morningstar-portfolio-analysis-tool. That makes three explorer tools and four portfolio tools for her inventory, and the last name is written with hyphens, unlike the others. Morningstar names portfolio strategy as one of the uses that its MCP-powered connector supports, together with investment decisions and due diligence, so she records that claim as Morningstar's own next to the tool names.